**Q: How do I test end to end that Security posture events from the Compliance API are landing in my SIEM properly?**

Generate a real activity, then test both delivery and deduplication.

First, have someone attest to a security control, meaning they record a statement about one recommended setting or practice. Next, run your read loop, the job that pages through `GET /v1/compliance/activities` over a look-back window and stores activities with an unseen `id`. Keep running it until it stores the new `org_security_control_attestation_updated` activity. These activities can become queryable late, so it may take more than one run.

Finally, run the loop once more. A working integration does not store that activity a second time. If a duplicate appears, check the deduplication on `id`, which is required because consecutive runs overlap.